`claude plugin update` in Claude Code changes one scope's block per run, where a block is a plugin's entry in `claude plugin list` with its own `Scope:` and `Version:` lines. At project or local scope, run it from the folder of each project that uses the plugin. If a block still shows version `unknown`, pass that block's `Scope:` value to the command:

```shell
claude plugin update formatter@my-marketplace --scope project
```